The `match_subject_prefix` reason on a failed Workload Identity Federation exchange directs attention to the federation rule's `subject_prefix`. Read the `sub` claim from the Idira Secure Workload Access JWT-SVID, the token your workload presents to get an access token for the Claude API. When `sub` turns out to be the SPIFFE ID of your workload, or of the spiffe-helper process that keeps its JWT-SVID in a file, change `subject_prefix` so that it matches that ID.